In late December 2026, Kwame is drafting the January staff bulletin for a logistics company on a Claude Enterprise plan. A friend at a smaller firm told him that Claude now retrieves sign-in numbers from email during browser work, and Kwame wants a date to give employees.

Anthropic's December 18, 2026 Claude changelog supplies one: on Enterprise plans, having Claude find verification codes will turn on by default on January 19, 2027. The same entry made the feature generally available on Team plans. It lets Claude find a two-step verification code in a connected app when a site asks for one partway through a task, then fill it with the user's OK. Kwame's bulletin can name the built-in browser in Claude Cowork and Claude in Chrome, since Enterprise plans don't include the cloud browser.